# Troubleshooting: the approval callback does not run in the Python Claude Agent SDK

**Symptom.** An application defines a function to approve Claude's tool calls, but some or all calls never reach it.

**Check the registration.** The callback is an async function with three parameters, and it has to be passed as `can_use_tool` on `ClaudeAgentOptions`, which is imported from `claude_agent_sdk`:

```python
from claude_agent_sdk import ClaudeAgentOptions


async def handle_tool_request(tool_name, input_data, context):
    ...


options = ClaudeAgentOptions(can_use_tool=handle_tool_request)
```

**Check what runs earlier.** The permission evaluation flow consults deny rules, the permission mode and allow rules before it reaches the callback. Any of those steps can allow or deny a call, and the callback then never sees it. File reads inside the working directories are one example of calls that run without it. This is expected behavior, because the callback is meant for tools that nothing earlier has approved. To inspect such calls, register a `PreToolUse` hook, which can allow, deny or modify them.

**Check the permission mode.** Claude Code does not call the callback in certain configurations, and `dontAsk` mode is one of them. An application running in that mode should not expect prompts from `can_use_tool`.

**Check the SDK version.** On Python SDK versions earlier than 0.2.140, `can_use_tool` needs the input stream kept open. Those versions require a `PreToolUse` hook returning `{"continue_": True}` alongside the callback. An application on an older release that lacks this hook should add it.